**Comparing two routes to document checks in the Accessfy Accessibility Checker**

Word and PDF documents are part of the stated scope of Accessfy Accessibility Checker – WCAG 2.2, a Claude marketplace plugin whose site is accessfy.ai. Its listing says the plugin looks for WCAG 2.2 accessibility problems in these documents as well as in web pages and HTML. The same summary adds a score broken down by POUR principle and standard, fixes for findings in code, screen reader simulation and reports.

Two parts of the plugin mention documents in their descriptions: the `/doc` slash command and the `accessfy-audit` component.

| | `/doc` | `accessfy-audit` |
|---|---|---|
| Documents named | Word (.docx) or PDF | Word/PDF documents and PDF forms |
| Web content named | None | Web pages and HTML |
| Checks with | Accessfy | The Accessfy tools |
| Correction described | Repairs Word files | Fixes problems |
| Other tasks named | None | Getting proof for a finding, simulating a screen reader, saving reports |

The `/doc` command is the narrower of the two. It checks one Word or PDF document for accessibility problems, and the repair it describes applies to Word files. The `accessfy-audit` component has the wider description, which spans web content and documents and names PDF forms separately from PDF documents.